**Which beta header covers MCP servers in Managed Agents, and does Google Cloud have this?**

The header is `managed-agents-2026-04-01`, and yes, Claude Models on Google Cloud (Anthropic managed) is a supported platform. The MCP connector, which links Claude Managed Agents to Model Context Protocol (MCP) servers, has beta status on all four of its platforms. The other three are the Claude API, Claude Platform on AWS and Amazon Bedrock.

Take care with the last one. On Amazon Bedrock, AgentCore Gateways take the place of server URLs, and the default permission policy for MCP tools is different, so check both points before reusing a setup there.